**I keep seeing "MCP" in material about financial AI agents. What is it, and who made it?**

MCP is short for Model Context Protocol, an open framework that Anthropic developed. In financial services, its role is to let agents connect to and interact with things outside themselves: external tools, applications and data sources. Anthropic's guide to building autonomous AI agents for financial services presents it as one of the technologies organizations can use to build such agents. An agent linking to a FactSet MCP server to gather sector trends is one example that the guide gives.